Imagine Claude requests `navigate`, `left_click` and `screenshot` in one turn, and the click fails. Your application shouldn't go on to take the screenshot. For the click, it returns a description of what went wrong and sets `is_error: true`. For the skipped screenshot, it sets the same flag and uses the fixed wording, character for character:

```
Not executed: an earlier action in this turn failed.
```

That is the failure rule for manually processing the Claude API's browser use tool, `browser_toolset_20260801`.